# Questions and answers: the `shared` block in the k12-lesson-differentiation skill

Anthropic's `k12-lesson-differentiation` skill makes a teacher plan and three tier documents from a file called `differentiation.json`. Its `shared` block is a registry for content that more than one document uses.

**What problem does the file solve?** It determines the contents of the set, meaning each task, scaffold, answer space, vocabulary item and teacher note, along with the exact wording of repeated material. The plan and tiers therefore cannot contradict each other. The skill's rule R6, same context and same core tasks across tiers, is satisfied by construction no matter how the documents get made.

**What can a `shared` key hold?** A string, one block, an array of blocks, or a faceted object:

```
{teacher: …, student: … or null, stimulus?: block[]}
```

**Do teachers and students see a faceted value the same way?** No. Students get the `student` facet followed by any `stimulus` blocks. The teacher page reverses the opening, with `stimulus` blocks first, the teacher facet next as plain script, and the student facet last as one "Students see" line.

**Does a key's name change how it renders?** Only for `standard`, which puts `standard_code` and `standard_text` together. Other names have no special rendering, so Claude composes vocabulary, misconceptions and sort buckets as blocks.

**What covers students who finish early?** The key `anchor_activity`. It is student-facing, written in the second person, and limited to directions with no rationale.

**What is `reflect_prompt`?** It stores the closing reflective question.